**Q: If one click fails in the middle of a turn, I assume the Python tool runner abandons every tool call in that turn. Right?**

Only partly. With the beta computer toolset (`computer_toolset_20260801`), the Anthropic Python SDK's tool runner, `beta.messages.tool_runner`, runs a turn's computer actions in order and stops at the first one that fails or is refused. The computer actions after that point don't run. Other, non-computer tools in the same turn still run.

Suppose a turn asks for `left_click`, then `type`, plus a lookup tool of your own. If `left_click` raises an error, or your `confirm` approval function refuses it, the runner skips `type` but still executes the lookup.